An existing Python chat call to Claude Opus 5.6 that uses string values for the system prompt and messages can start caching its history without restructuring those strings:

```python
import anthropic

client = anthropic.Anthropic()

response = client.messages.create(
    model="claude-opus-5-6",
    max_tokens=1024,
    cache_control={"type": "ephemeral"},
    system="You are a helpful assistant that remembers our conversation.",
    messages=[
        {"role": "user", "content": "My dog is called Pepper."},
        {"role": "assistant", "content": "Pepper is a lovely name."},
        {"role": "user", "content": "What is my dog called?"},
    ],
)
print(response.usage.model_dump_json())
```

The only addition is the line `cache_control={"type": "ephemeral"}`. That top-level argument is automatic caching in the Messages API. It works on each platform except Amazon Bedrock (`bedrock-runtime`), and the usual minimum token thresholds for caching still apply.